# Tuning notes: where time goes in a programmatic tool calling workflow

These notes apply to programmatic tool calling on Claude Platform, where a supported model such as Claude Fable 5.1 writes code that calls your tools inside a code execution container (tool version `code_execution_20260120` or later). The running example is a library assistant that checks availability for a reading list of 30 titles.

**Model sampling.** Inside one code execution, tool calls follow each other without the model being re-sampled. Thirty similar availability checks therefore belong in a single execution where possible, since splitting them up gives away that latency benefit.

**State between requests.** If the user next asks which of those titles are at a nearby branch, send the request with the same container. Reusing a container across related requests keeps the state that the earlier work built.

**Your own tool.** Claude's code is waiting while the availability check runs, and the wait ends after about 4 minutes. Send each result back as soon as you have it. If the check is slow, consider making it faster, because slow tools are what lead to container expiration problems.

**Results that can't be parsed.** A fast reply is wasted if the script can't read it. Claude's code deserializes each result, so the tool has to return string data that can be deserialized, with JSON or another machine-readable format working best. The tool description should spell out the output format, including structure and field types. Returning only the necessary data, such as a title and a copy count, also keeps processing overhead down.